Anthropic's eval-audit-and-sweep skill puts two legends on each sweep plot. The series legend has one entry per model x thinking combination and is titled "dashed = thinking on", since that is the only non-obvious encoding. A second, small legend of grey markers explains marker size as effort. In the example matplotlib skeleton, `ax.add_artist(leg1)` keeps the first legend before the second is built from `plt.Line2D` handles:

```python
leg1 = ax.legend(loc="lower right", title="dashed = thinking on")
ax.add_artist(leg1)
ax.legend(handles=[plt.Line2D([], [], marker="o", color="grey", ls="",
                              markersize=EFFORT_SIZE[e], label=f"effort = {e}")
                   for e in EFFORT_SIZE], loc="center left")
```